**Our admin controls plugins and hasn't turned on the HR one. Am I blocked from building a review skill for managers in Cowork?**

You are not blocked. The Human Resources plugin for Claude Cowork is optional when you build a /manager-review skill, the reusable review process that your managers run. If your admin manages plugins and this one isn't available yet, skip that step, because the prompt that asks Claude to build /manager-review works without it.

The plugin gives you a starting point. It streamlines people operations across recruiting, onboarding, performance reviews, compensation analysis and policy guidance, and it ships with /performance-review and other people-ops skills. Add it if it is available to you, and otherwise proceed with your own framework documents and the prompt.